**Every Friday I paste the same long explanation into Claude about how our release notes should be laid out, and honestly I'm tired of it. Is there something built for this? A connector, maybe?**

What you want is a skill. Skills are written instructions, optionally with scripts and reference files, that Claude loads when a task calls for them, and they are the right choice whenever Claude should follow your process or do a task in a particular way. A release-note format is a typical case, and so are a contract checklist and a weekly report. An MCP connector solves a different problem: it gives Claude access to a tool or data source, such as your issue tracker.